**Totalling revenue, sales and spend in Zoho Books**

Getting a summed revenue total for a date range in Zoho Books means calling `list_invoices` with `response_option=3`, using `customer_id` or `item_id` for a per-customer or per-item view. Breaking spending down means grouping `list_expenses` results on `vendor_name` or `account_name`. Sales by product or customer come from grouping invoices by line `item_name` or by `customer_name`, and orders that have no invoice yet appear in `list_sales_orders`. Claude follows this mapping when it runs the report-builder skill from Anthropic's Small Business plugin.